**Finding a terminal session from inside Claude Desktop**

A person already working in Claude Desktop can pull in a conversation begun in the Claude Code CLI on the same computer. Once that conversation is closed in the terminal, Desktop can list the CLI-started sessions, filter them by branch, folder, or title, and preview where each one stopped. Selecting an entry continues it in the app. The list opens with `/resume` in the Code tab's prompt box. SSH, WSL, and cloud sessions don't offer this command, so it has to be typed in a local session.